**Conditions for using Include your connectors**

**Include your connectors**, which the Claude Console might offer when you publish an OAuth app in the Sign in with Claude beta, submits connectors with the app's review. Use it only if you can show your Claude sign-in button to everyone as soon as the app's status is **Active**. Test each connector before including it. Afterward, check the status of each connector, because Anthropic can approve the app without approving a connector.